**Q: I'm a little wary of hooking an MCP server up to my laptop, because I don't want it opening sensitive files by accident. Does MCP have anything for this?**

The Model Context Protocol (MCP) has roots, which grant a server access to specific files and folders on your local machine. They help prevent accidental access to sensitive files outside the approved areas. The protection depends on the server implementing the root checks itself, since the MCP SDK does not enforce root restrictions automatically. A typical server does this with a helper such as `is_path_allowed()`, which its developer writes to test each requested path against the approved roots before any file operation.